**Saved the new description, but the public entry looks the same**

Technical writer Nadia rewrote the description of her company's published MCP (Model Context Protocol) directory listing. The old wording still shows, and she asks an admin what happened to her work.

The admin opens Anthropic's Compliance API activity feed, `GET /v1/compliance/activities`, filtered to `mcp_directory_server_updated`, and reads the `action` field:

- `edited`: the listing, or the information kept for its review, was saved. Most edits to an already published listing then wait for review.
- `submitted`: a draft listing was sent for review.
- `pending_edit_discarded`: an edit that had not been published yet was thrown out.

```
GET /v1/compliance/activities?activity_types[]=mcp_directory_server_updated
```

An `edited` entry alone suggests that Nadia's change may be awaiting review. A later `pending_edit_discarded` for the same `mcp_directory_server_id` would show that an unpublished edit was dropped.